A wipe of the now-closed Claude Science desktop app's folders also removes the work that a member could otherwise add to Claude. Before a wipe, have members add their work at claude.ai/move-claude-science and copy any other files they need out of the data folder. Afterward, a member who was signed out signs in again, and sets up again any connectors or keys that the wipe deleted or left unreadable.